Keep-awake, added to Claude Desktop in v1.46388.1 (2026-09-04), stopped the computer from idle-sleeping while Claude was working in the Code tab. The release put a "Keep computer awake while Claude works" setting under Settings > Claude Code, together with a "Keep awake on battery power" option. It also added a "Keep computer awake for this session" item to the session menu and a one-time notice shown after a long task.